**Q: My `.bat` credential helper for Claude Desktop on 3P gets its argument wrapped in quote marks I never typed. Did I configure something wrong?**

Nothing is wrong with your configuration. In Claude Desktop on 3P (third-party mode), `inferenceCredentialHelperArgs` lists the arguments passed to the credential helper script, the executable that prints the inference credential. On Windows, a `.cmd` or `.bat` helper script receives each of those arguments in double quotes. Read the argument with `%~1`, which strips them:

```bat
set "FIRST_ARG=%~1"
```

Whatever you pass this way, keep secrets out of the arguments, since the diagnostic report and other processes on the device can see them.